**Holiday cottages that look too good**

A vacation rental site has had guests arrive at cottages that barely resemble the listing. Henrik suspects some hosts are posting computer-made interiors, so he drafts a prompt asking Claude Opus 5.6, through the Claude API, to stamp each photo "real" or "generated" and hide the listing accordingly.

That check would be unreliable. Claude, including Claude Opus 5.6, cannot determine whether an image is AI-generated, and it might be incorrect when asked. It should not be relied on to detect fake or synthetic images. A wrong stamp could hide an honest host or approve an invented room.

Henrik drops the verdict and handles authenticity outside the model, with staff following up with hosts. Claude still suits the tasks it is made for: he sends several labeled photos in one request and asks it to describe differences between them for a person to review.